**Project files in exports from Claude Desktop 19.9903.0 and 20.3155.0**

In Claude Desktop 19.9903.0 or later, a new project has only the folders the user chooses. A Claude Desktop on third-party (3P) export to a new device therefore moves its files only if a chosen folder is directly inside the **Projects** folder (by default `~/Claude/Projects`). From version 20.3155.0, files that the user adds to a project also move, because the app keeps them in such a folder. On the new device, the project's page lists that folder in the **Folder** row and doesn't list the files under **Files**.